GetYourGuide is a plugin listed in the Claude marketplace on claude.com, at https://claude.com/marketplace/plugins/getyourguide. Its tagline in the marketplace is "Book Tours & Activities". The listing page carries an "Add to Claude" link, which opens in a new tab, so a user can add the GetYourGuide plugin to Claude from there.